Kindora Funder Discovery, a Claude marketplace plugin for nonprofit funder research, lists eight tools on its marketplace page. In the order given, the first four are `search_funders`, `get_funder_profile`, `get_990_summary` and `get_foundation_grants`. The remaining four are `get_ntee_codes`, `get_funder_stats`, `list_tools` and `health_check`. The listing gives these tools by name only.